`not_found_error` with status 404 is how the Claude API reports that the `anthropic-workspace-id` header names a workspace outside the Developer API key's reach. Its message, ``Workspace `<uuid>` not found.``, identifies the workspace by UUID, so it won't show the `wrkspc_` ID that you sent. The workspace may not exist, or the key may work only in another workspace. For a key scoped to the organization, the key's owner may lack access to that workspace.